# Annotated snippet: describing a Security posture attestation in one line (Python)

An attestation is a person's saved verdict on a security control. When the Compliance API's Security posture response includes one, this Python helper turns it into readable text.

```python
from datetime import datetime

REASONS = {
    "check_passing": "check passes, no risk to accept",
    "setting_changed": "value differs or risk already ended",
    "review_due": "end date reached",
}

def describe(att, comments_status):
    state = att["state"]
    if state in ("in_force", None):
        effect = "in effect"
    else:
        effect = "not in effect: " + REASONS.get(state, "unknown state")
    made = datetime.fromisoformat(att["attested_at"].replace("Z", "+00:00"))
    if comments_status != "available":
        note = "(comments unavailable)"
    else:
        note = att["comment"] or "(no comment saved)"
    return f"{made:%Y-%m-%d} {effect} {note}"
```

**Two states count as in effect.** They are `in_force` and `null`, and `null` occurs only on manual controls. Anything else, including a state the code has never seen, is treated as not in effect. Similar caution applies to the control itself: count an unknown `status` by its `rating`, and read an unknown `rating` as not Passed.

**No expiry is calculated.** The response carries no end date, so `state` decides. An attestation stops applying at 00:00 UTC on its end date, and a saved end date is the `review_date` of the attestation activity.

**One reason is printed.** If several apply, the API reports `check_passing` ahead of `setting_changed`, and `setting_changed` ahead of `review_due`. The state `setting_changed` covers a check that fails on a value other than the accepted one, and an accepted risk already recorded as ended. On an automatic control, an attestation is suspended while the check's value differs from the one it was saved on.

**Time and note.** `attested_at` is an RFC 3339 UTC time. `comment` holds up to 2,000 characters and is `null` whenever `comments_status` is not `available`, which is why the helper tests that first.